# Decision guide: which endpoints to use for tunnel token rotation

Two sets of tunnel endpoints exist in the Claude API. The Admin API has endpoints at `/v1/organizations/tunnels`. The Tunnels API, whose endpoints sit under `/v1/tunnels`, supersedes them. The Admin API endpoints have not disappeared: they remain available during a migration window.

**Writing new tooling?** Build on the Tunnels API, as it is the successor. To replace a tunnel's connector token, call `POST /v1/tunnels/{tunnel_id}/rotate_token`, which rotates the token and returns a fresh value.

**Maintaining scripts that call `/v1/organizations/tunnels`?** They can keep calling those endpoints while the migration window lasts, and that period is the time to move them to the Tunnels API.

**Concerned about stability?** The Tunnels API is in research preview and may change without a deprecation period. Keeping tunnel calls in one place in a codebase makes such changes easier to absorb.

**Deciding which headers to send?** For the rotation endpoint:

- `anthropic-beta` has to include `mcp-tunnels-2026-06-22`. The Tunnels API requires it.
- `anthropic-version` is optional.
- `anthropic-workspace-id` is optional.

**Want a note attached to the rotation?** Send the optional `reason` body parameter, a free-text string of at most 1024 in length, which is recorded for audit. It may also be null. If no note is wanted, an empty body of `{}` is enough.